**Weren't earlier AI models already saving lawyers plenty of time before tools like GC AI moved to stronger ones?**

Not in the view of Cecilia Ziniti, Co-founder and CEO of GC AI, the Claude-powered platform for in-house legal teams. "Before using stronger models, legal AI systems required more manual prompting and editing to reach a useful result," she said in Anthropic's case study. She acknowledged that the technology could assist with drafting and research, but said outputs often needed significant cleanup before use, limiting their practical value for busy legal teams. Lawyers also had to verify sources. With that burden added, she said, "early AI models alone didn't save time or yield more excellent results for most lawyers."